# Memo: Mounting a Community Repository on an Agent Session

**To:** Platform engineering
**Re:** Request to mount an open-source project on Claude Managed Agents (beta `managed-agents-2026-04-01`)

**Request.** The support tooling group wants cloud sandbox sessions to mount a community-maintained repository through a `github_repository` resource. Self-hosted sandboxes are out of scope because they don't support that resource.

**What mounting does.** At session start, the platform scans the repository for skills, which are instruction folders stored at `.claude/skills/<skill-name>/SKILL.md` in the repository root, in the same format as uploaded custom skills. The agent is given each discovered skill's name, description and sandbox path. When a task matches a skill, the agent reads its `SKILL.md` and any bundled scripts or resources. No review step stands between the repository and the agent.

**Risk.** Repository skills are agent instructions, so anyone able to commit to the project can influence what our agent is told to do. Content in `.claude/skills/` can be added or edited by:

- a merged pull request from an external author,
- a compromised dependency,
- any contributor with commit access.

Injected text is more than a quality problem. Session tools such as `bash`, which runs shell commands, and `web_fetch`, which retrieves content from a URL, give those instructions real capability.

**Conditions for approval.**

1. The group confirms that it trusts the repository. Untrusted repositories are not mounted.
2. Because the project accepts external contributions, someone audits `.claude/skills/` before the mount.
3. The audit reads each `SKILL.md` together with the scripts and resources beside it, since the agent reads those on a match too.

**Status.** Pending the audit.